**Q: We're on GitLab, not GitHub. Claude Code's `/ship` watch hit "terminal prompts disabled". How do I give git my credentials?**

On any host other than GitHub, save a sign-in from a second terminal in your checkout. First check for a credential helper:

```shell
git config credential.helper
```

If that prints nothing or `cache`, follow `git help credentials` to set up a helper that keeps your sign-in. Git's `store` helper saves it unencrypted on disk. Next, run this and sign in when git asks:

```shell
git push --dry-run --no-verify origin HEAD
```

Setting up a helper ends the watch, Claude's ongoing work on your request under `/ship` or `/steward`. Restart it by typing `/steward` at the Claude Code prompt, repeating any `+botname` or base branch that you named.